Handing a job to a different workflow is a built-in option when an agent is reducing the wait in a Claude application with the claude-api skill. Counting the destinations gives five in total. Spend has `cost-optimize`, the sibling of `latency-optimize`, and the other four that the latency workflow hands over to are `preserved-thinking-migration`, `hillclimb`, `prompt-audit` and `build-eval`.